Field crews at a land surveying firm pull parcel maps through Claude. An intern has been asked to seed a second machine from the first and wants an exact list of what to carry over.

When a Docker Compose host joins an MCP (Model Context Protocol) tunnel in Claude Enterprise, four items are copied from the first host, the one set up first:

- `docker-compose.yaml`
- `config/`
- `data/tls.crt`
- `data/tls.key`

The two TLS files are on the list because an added host uses the first host's server certificate and certificate authority. Once they arrive, both need owner `65532` and mode `0600`, and any copy made during the transfer must be deleted.

The connect token isn't among the four. The added host gets a token named for it from an Owner or Primary Owner. Its `.env` file is created on the host, using the first host's values.